# Rewinding and forking in the Claude Code VS Code extension

The VS Code extension for Claude Code puts rewinding in the chat panel. Hover over a message, click the rewind button on it, and pick one of four options. They differ in what happens to the conversation and what happens to your files.

| Option | Conversation | File changes |
|---|---|---|
| **Rewind code to here** | Kept in full | Reverted to before this message |
| **Fork session from here** | New branch starts at this message | Kept |
| **Fork session and rewind code** | New branch starts | Reverted to before this message |
| **Rewind session to here** | Session replaced by a copy that ends before this message | Kept intact |

**Rewind code to here** works within the limitations of checkpointing, the feature that tracks Claude's file edits. For instance, a file that only Bash commands changed is not tracked and stays as it is; version control such as Git is the way to revert it.

**Rewind session to here** has two requirements: Claude Code v2.1.339 or later, and the **New Look** setting turned on. The later messages remain readable, because the original session can be opened under **Archived sessions**.

Branching is also available without the chat panel's button. The `/branch` command or `claude --continue --fork-session` lets you try a different approach while the original session is preserved intact. The Summarize options in the `/rewind` menu serve another purpose: they compress context in the session you are already in, like a targeted `/compact`.